When Search Console's generative AI totals disagree from one view to another, for instance between chart, page, country, device and date figures, the mismatch can be reconciled by stating the scope explicitly: canonical, aggregation, row-limit and date. According to its Claude marketplace listing, the Automations.app AEO & AI Overview Optimizer plugin handles this task with the skill named `aio-aggregation-reconciliation`.